In the `legal-builder-hub` plugin from anthropics/claude-for-legal, two features read from the profile that the cold-start interview writes: the starter-pack recommendation and the auto-updater's filtering. A generic profile therefore produces a generic starter pack, with skills that are plausibly useful but not matched to the user's actual practice. Specific answers about what kind of lawyer the user is and what they do most produce recommendations that fit their work.